**When another Claude Code mod calls `$.settings.read` and my `settings.read` hook answers with `{ value }`, what does that mod actually get back?**

Its call resolves to your `value`. If the mod asked for a particular `key`, the call resolves to that key taken from your `value` instead.

For that reason, `value` should be a whole object and not an array, even when the calling mod wants only one key. A straightforward way to produce one is to await `next(e)`, the next handler in the chain, then spread the `value` it returns and set the key you're changing. If `next(e)` returns a `{ deny }` from a later hook, it has no `value`, so return it unchanged.